Aiko builds the weekly report for a support department and finds that agents label tickets inconsistently. Some record a type, some an urgency, and few note which part of the product is involved.

The ticket-triage skill in Anthropic's customer-support plugin (anthropics/knowledge-work-plugins) addresses this in its second step, which tells Claude to attach the same labels to every ticket. Each one gets a primary category, chosen from bug, how-to, feature request, billing, account, integration, security, data and performance. A secondary category is optional and is added when applicable. Each ticket also gets a priority from P1 to P4, based on impact and urgency. Finally, Claude is told to identify the product area that the issue maps to.

The three labels appear at the top of the skill's output, where Aiko can find them:

```
**Category:** [Primary] / [Secondary if applicable]
**Priority:** [P1-P4] — [Brief justification]
**Product area:** [Area/team]
```